`gitlab_configuration_created` is an activity type in the Claude Compliance API feed at `GET /v1/compliance/activities`, with the object name `GitlabConfigurationCreated`. It records that an organization admin created a self-managed GitLab configuration for syncing plugin marketplaces. The required string `gitlab_configuration_id` identifies the configuration. Three further fields are optional and nullable: `display_name`, `hostname` (the hostname of the GitLab instance) and the number `port`.

```
GET /v1/compliance/activities?activity_types[]=gitlab_configuration_created
```